The cold-call-prep skill from the Law Student plugin in Anthropic's anthropics/claude-for-legal repository holds that professors cold-call, or question students in class, in recurring patterns. It predicts across five categories: Facts, Holding/rule, Reasoning, Application/hypos and Policy/theory. From these it picks 6-10 questions and ranks them by how likely each is to be asked first. The skill's stated basis for the order is that Facts usually go first, then Holding, then the harder categories.